**Worked example: a slow data export in Claude Managed Agents, step by step**

An analyst asks an agent on `claude-sonnet-5-5` to export a year of orders through a custom tool that runs for several minutes. The session was created with async tools, a beta feature of Claude Managed Agents.

1. The analyst's app sends the task.
2. The agent has no direct access to the export tool in this session. It writes a short script that calls the tool, and Anthropic's servers run that script. Built-in tools and MCP tools are reached the same way, and calls to any of the three kinds can run while the agent continues.
3. The script calls the export tool and waits for the result. The agent does not have to.
4. The agent now waits for one of three things: output from a script, the end of a script, or a message.
5. A message comes first. The analyst asks for an outline of the report that will use the data, and the agent replies while the export is still running. At this point the agent could also have started more scripts or gone back to waiting.
6. The export finishes. Its result goes to the script that made the call.
7. The script gives its output, the agent reads that output, and it answers the app.

Replay the same request in a session without async tools and step 5 changes. An ordinary tool call holds the agent until the result arrives, so the outline request gets no answer, and no other work happens, until the export ends.